A bakery-supply wholesaler routes its demand-forecast chat through LiteLLM to Claude Opus 4.7. Requests never say how much work the model should put in, and the web page sits idle until words appear. The team is moving to Claude Opus 5.6.

The missing setting is the effort level. Claude Opus 5.6 has a lower default effort than Claude Opus 4.7, so the team should set the level explicitly. `medium` is the recommended starting point for testing. This step applies from Claude Opus 5, 4.8, 4.7, 4.6, and 4.5, and from Claude Sonnet 5.5 and 5.

The idle page is a second item. Apps that stream summaries, use LiteLLM, or have a client that waits for text should show progress and avoid timeouts. That applies from all the models above, plus Claude Opus 5.5 and 4.1.